Teaching resources that are free and aligned to the national curriculum are available to Claude users through a plugin in the Claude marketplace on claude.com. The resources are Oak's, and the plugin that offers them is named Oak National Academy. Someone who wants them can add the plugin to Claude from its marketplace page, where the option is labelled "Add to Claude".